**`recommended_model` and an overloaded fallback model**

`recommended_model`, a field inside `stop_details`, helps explain why server-side fallback didn't run. Server-side fallback is the Claude API beta (header `server-side-fallback-2026-07-01`) that retries a refused request on another model. In certain cases the retry doesn't happen: the caller gets the previous model's refusal, and no later entry in `fallbacks` runs. One such case is a fallback model that is rate limited or overloaded, and then `stop_details.recommended_model` holds that fallback model's name.